**Q: I count three agents in Anthropic's feature-dev plugin, each tied to one phase of the workflow, and I think I can also call them myself. Do I have that right?**

You do. The Feature Development Plugin includes three agents, and the `/feature-dev` workflow triggers each one automatically in a particular phase:

- `code-explorer` runs in Phase 2, Codebase Exploration.
- `code-architect` runs in Phase 4, Architecture Design.
- `code-reviewer` runs in Phase 6, Quality Review.

All three can also be invoked manually. You can call `code-explorer` when exploring code, `code-architect` for architecture design, and `code-reviewer` after writing code, without going through the seven phases.